**What else stops working if I disable cloud sessions for Claude Code?**

*I'm about to switch off cloud sessions in a custom role. Any side effects?*

Two other things go with it. On a Claude Enterprise plan, the Claude Code cloud sessions capability in a custom role lets members run Claude Code sessions in the cloud. When it is off, those members also lose Claude Code remote control, which means controlling sessions on their own computer from claude.ai/code or Claude Mobile. They also can't start fixes in Claude Security, the feature for finding and fixing code vulnerabilities with Claude. Check whether the members set to "Custom" depend on either before you change the role.